`IMAGE-CREDITS.md` is the credits file for the product images in the retail example of the anthropics/commerce-agents GitHub repository. It sits in `examples/retail/storefront-web/public/products/` and states that every image in that directory is dedicated to the public domain under CC0 1.0 or is a public-domain work. A table in the file gives each image's file name, fictional ACME product, source, creator and license. Those sources are recorded for provenance, since CC0 requires no attribution. Eight of the nine listed images are CC0 1.0, and `AR-2108.webp` is marked "Public domain (1880s print, Library of Congress)".